**Counting threads: each open async Claude stream holds one**

Four async streams running at once on a fixed pool of four threads leave none free, since every stream occupies a thread from start to finish. In the Anthropic Java SDK this becomes a client-wide problem when that bounded pool is also passed to `completionExecutor`, which starts async requests and processes their responses, because the client's other async calls are then delayed. Keep the two pools separate. The pool for stream handlers is set once per client with the builder method `streamHandlerExecutor`.

```java
AnthropicClient client = AnthropicOkHttpClient.builder()
    .fromEnv()
    .streamHandlerExecutor(Executors.newFixedThreadPool(4)) // not shared with completionExecutor
    .build();
```